A founder without a technical background built a recruiting platform that syncs with Zoho Recruit, scores candidates, runs AI interview bots and offers a client portal, and he was already demoing and selling it when Anthropic wrote its customer case study. The founder, Shane, created it on Anything, whose agent is powered by Claude. His product, an applicant tracking system (ATS) combined with client intelligence, is called PipelinePro.